A tool call can satisfy its schema and still hold an incomplete value. Three endings of a Claude API response allow this: hitting a stop sequence, a refusal and reaching the context window limit. In each, the response can retain a truncated call as long as it conforms. The behavior belongs to strict tool use, the mode enabled by `strict: true` on a tool.